**Can I still start the reply for Claude Haiku 5.5 if I disable thinking?**

*I end `messages` with a partial assistant turn so that the model carries on from it. That worked on Haiku 4.5 with thinking off, so it should work here too, right?*

No. The technique is called an assistant prefill: a last assistant turn in `messages` that the model continues. Claude Haiku 4.5 does allow a prefill as long as thinking is off. Claude Haiku 5.5 refuses it with a 400 error, and turning thinking off with `thinking: {"type": "disabled"}` doesn't change that.

For Claude Haiku 5.5, make the final entry in `messages` a user turn, and replace the prefill with a technique that matches its purpose, such as structured outputs for controlling the output format.